The finance lead at a design studio is leaving next month. She was the one who authorized a third-party copywriting app to charge its Claude usage to the studio, and the office manager worries that the app will stop working on her last day. He is also unsure whether each designer needs a separate approval.

Neither worry applies to linked billing, the beta feature that connects a Claude Console organization to an app so that Anthropic bills the organization directly. The link belongs to the organization, not to the person who approved it, so it stays active after the approver leaves.

One approval, given by a user with the Admin or Billing role, covers the whole organization, so the designers have nothing to approve individually. An organization can have one link per app.